**Why Claude Code can edit files while drafting a plan**

Edits during planning are possible when Claude Code never actually entered plan mode, the permission mode that usually blocks edits through Claude's file tools until you approve. That is what happens in sessions with the plan sidebar (v2.1.346 or later, started in fullscreen mode, terminal 110 columns or wider). There, typing `/plan` or requesting a plan or plan mode in the terminal keeps whichever permission mode was already active, so everything that mode permits, edits included, remains available to Claude.